A backend engineer's Python application runs an agent that looks up flight fares, and he wants his own code, not just Claude, to pick up the fares as structured data after each tool call. In the Python Claude Agent SDK, an application reads such data from the `tool_use_result` field, and the tool has to supply it as `structuredContent`, the optional JSON object on a tool result. An `@tool` handler can't do that, because the decorator forwards only `content` and `is_error`. He has two kinds of server to return it from:

- A standalone server: he runs a separate MCP server and connects to it.
- An in-process server: he creates an `mcp.server.Server` object and passes it in an `McpSdkServerConfig`. This option requires Python Agent SDK 0.2.140 or later.

With either one, a successful call's non-empty `structuredContent` replaces the text blocks that Claude would otherwise receive.